Cyera Agent Guardian is Cyera's product for securing Claude environments. Cyera's Claude Marketplace listing says it establishes an active control layer across those environments. The layer secures data in three states, at rest, in motion and in use, and the listing credits it with continuous visibility, governance and control at every interaction point.